A product manager runs a research agent for quick definitions before meetings. He wants a short answer from a single lookup, and has started hunting for a setting that caps the searching.

The examples in the Claude Cookbook guide "The one-liner research agent" (September 12, 2025) handle this in the question's own wording. They call `send_query()`, the entry point of the guide's Python research module built on the Claude Agent SDK, and append an instruction:

```python
from research_agent.agent import send_query

result = await send_query("What is the Claude Code SDK? Only do one websearch and be concise")
```

In both runs shown with "Only do one websearch and be concise", one about the Claude Code SDK and one about Anthropic, the activity log listed a single call to WebSearch, the built-in web search tool. The limit is a request in the prompt rather than a parameter, so he adds the sentence to each question he wants kept brief.